During an on-call setup for Claude Tag, claude.ai attaches a Bundle as part of the process. A script that uses the Claude Tag API (beta, Claude Enterprise organizations only) to update the instructions of every Bundle it lists will find this one in the list and can read it. The update itself is rejected, as is any change to the Bundle's repositories, plugins, credentials, or domain entries. That Bundle is called the on-call Bundle, and the rejection is `400` with `bundle_on_call`.